**Planning to look up org members from Terraform. Any side effects?**

*I want to read user details for our Anthropic organization through a data source. Since it only reads, I figure nothing gets saved.*

Something does get saved. The Anthropic Terraform provider has two data sources for members, `anthropic_organization_user` and `anthropic_organization_users`. If your configuration uses either one, Terraform state holds members' names, emails, and roles, in plain text like the rest of state.

Those member details are tied to using these data sources, so check whether your configuration needs them before you add one. Marking values as sensitive won't change the outcome for state: it hides a value from plan output, but Terraform stores the value in state anyway.